An engineering manager at a logistics software vendor has been letting Claude users reach her company's MCP server without a catalog listing. Before deciding whether to apply for one, she asks whether listed services run on some different system inside Claude than the one her customers use now.

Two kinds of connectors are involved. Directory connectors are MCP servers listed in the Connectors Directory, the catalog shared by claude.ai, Claude Desktop, Claude Mobile, Claude Code, and Cowork. Her current setup is a custom connector. Both kinds run on the same infrastructure, so a listing doesn't move her service to another system. What a listing does bring is a place in the usage-ranked catalog and automatic eligibility for Suggested Connectors, the in-chat recommendations shown when a connector is relevant to the user's task.